**Comparing Red Team Access and Specialized Access in the Cyber Verification Program: accounts and devices**

Anthropic's Cyber Verification Program (CVP) sets security requirements for each access level that a customer holds. Red Team Access and Specialized Access share many rules, but Specialized Access asks for more on sign-in accounts and on devices. Both sets of rules apply to Approved Users (the people admitted under the grant) and to the Granted Workspace (the workspace the grant covers).

| Topic | Red Team Access | Specialized Access |
|---|---|---|
| Account domain | Customer's domain | Customer's own domain |
| Single sign-on (SSO) | Not listed in the account rule | Identities must be federated through the customer's SSO |
| Accounts refused | Personal, webmail | Personal, webmail, non-federated |
| Device | Customer-controlled, not personal | Customer-controlled and customer-managed, not personal |
| Operating-system updates | Automatic or regularly scheduled | Automatic or regularly scheduled |
| Malware protection | Not listed in the device rule | Required |

The Specialized Access malware rule can be met in two ways. A device may run application allow-listing or deny-listing in enforce mode, or it may run an endpoint detection and response (EDR) agent in block or prevent mode. A managed virtual desktop or enclave that meets the same standard also qualifies.

To see which gaps you have, ask two questions. First, do your users' organization-domain accounts go through your SSO? If they do not, they satisfy the Red Team account rule but fail the Specialized one. Second, is every device that reaches the workspace managed by you and running one of the enforcing controls? A company-controlled laptop with scheduled updates and neither control meets the Red Team device rule only. A personal laptop or a webmail address fails at both levels.